**Where is the line between cached and uncached tokens in a Claude request?**

*I put `cache_control` on a long reference document, and a short customer question follows it. Which usage field does each part land in?*

The last cache breakpoint in your Messages API request decides it. A breakpoint is the point that `cache_control` marks for caching. Tokens before it go into one of two fields: `cache_read_input_tokens` if they were already cached, or `cache_creation_input_tokens` if they are being written to the cache on this request. Tokens after it are reported as `input_tokens` and aren't eligible for caching.

In your layout, the document shows up as a write when the entry is created and as a read on later hits, while the customer's question counts as `input_tokens`.